**Q: How does Claude Academy suggest deciding what to hand off to AI?**

Claude Academy encourages learners to ask themselves which tasks should be delegated to AI in the first place and which should stay with them. Anthropic's August 20, 2026 post offers two examples. A person might draft the sensitive parts of a memo themselves and leave putting together the summary slides to AI. Or they might have Claude help with exploratory data analysis and do the final checks themselves. Behind this is Anthropic's belief that, while the conversation with an agent is critical, the moments surrounding AI use are just as important.